"CLI scripting and automation" and "CLI authentication options" are two guides for `ant`, the command-line tool for the Claude API, that pick up where its input and output mechanics leave off. The scripting guide deals with version control for API resources, scripting patterns, and using the CLI from Claude Code. The authentication guide deals with API keys, headless hosts, multiple workspaces, and named profiles, which are the profiles that the global `--profile` flag selects for a command.